The wrapper library for a drone-survey company's reporting tool builds a typed options object and hands it to Claude's model-listing method. One field of that object carries beta names. Following an upgrade to an SDK for Claude API version `2026-10-21`, the field no longer exists on the type.

Non-beta Models methods stopped taking `betas` in these SDKs, and their parameter types lost the field along with them:

- Python: `anthropic.types.ModelListParams`
- TypeScript: `Anthropic.ModelRetrieveParams` and `Anthropic.ModelListParams`
- PHP: `Anthropic\Models\ModelRetrieveParams` and `Anthropic\Models\ModelListParams`
- Ruby: `Anthropic::ModelRetrieveParams` and `Anthropic::ModelListParams`

A wrapper that needs beta headers should stop putting `betas` on these types and call the beta namespace: `client.beta.models` in Python, TypeScript and Ruby, or `$client->beta->models` in PHP. In TypeScript that is `await client.beta.models.list({ betas: [beta] })`.